Seven categories sort the columns of a table that is being profiled. A foreign key or entity ID is an Identifier. A categorical attribute used for grouping or filtering, like status or region, is a Dimension. Revenue or duration is a Metric, and `created_at` is Temporal. A free-form notes field counts as Text, a true/false flag as Boolean, and JSON, arrays or nested structures as Structural. Each column gets one category. This classification belongs to the `/explore-data` skill in Anthropic's data plugin, in the anthropics/knowledge-work-plugins repository.